**"Are these verdicts right?"**

That question is what Claude asks the person once it has audited a multi-agent system and assigned every agent a verdict, the decision on whether it is merged, folded into the main agent, called as a tool or kept. It forms the Need part of the check-in. The person also gets Claude's proposed order for working through the plan and the reasoning behind that order, which make up the Recommend part. Both belong to the check-in that closes Step 0 (Audit) of Anthropic's single-agent-loop-kit skill.